Agents, Environments and Sessions are the three Claude APIs in beta, and beta features are accessed through beta headers. The Agents API defines reusable, versioned agent configurations for Claude Managed Agents. The Environments API configures sandbox templates for agent sessions. The Sessions API runs stateful agent sessions in managed cloud sandboxes. Their endpoints:

```http
POST /v1/agents
GET /v1/agents
POST /v1/environments
GET /v1/environments
POST /v1/sessions
GET /v1/sessions/{id}/events/stream
```